**Q: What are my top-level choices for multiagent setups on `anthropic_beta_agent` in Terraform?**

There are two. The Anthropic Terraform provider gives this Managed Agents resource an optional `multiagent` attribute for multiagent orchestration configuration, and its nested blocks are `coordinator` and `multiagent_20261001`, both optional. The `coordinator` block holds an `agents` list of the agents that the coordinator may spawn as session threads. The `multiagent_20261001` block holds three settings named `advisor`, `subagents` and `workflows`. The provider's own example for the resource uses the second block:

```terraform
multiagent = { multiagent_20261001 = { workflows = { enabled = {} } } }
```